A developer who asks to "add cart" or "add UI" to an agent built on anthropics/commerce-agents is not asking for one of the ten flows. Every agent already has the cart, checkout and presentation tools, with rules written into the static prompt and tool descriptions. What remains is to check the base tools listed for the agent's role and to pin how they behave with eval cases. This is the handling that the `/add-commerce-flow` command of the commerce-builder Claude Code plugin prescribes.